**Q: Where does the gateway's API key go in Claude Desktop on 3P? I looked through the Admin Console and found nothing.**

It goes in the managed-configuration key `inferenceGatewayApiKey`, which the app labels Gateway API key. The value is a string holding the API key for the inference gateway you configured, and the key has been supported since version 1.2581.0. You didn't overlook it: this key is not available in the Admin Console. Set it in an MDM profile or the local configuration file, or return it from a bootstrap server. The gateway's address is a separate key, `inferenceGatewayBaseUrl`, and `inferenceGatewayAuthScheme` controls which header carries the credential.